**Quick check: the futility cutoff in Anthropic's clinical-trial-protocol skill is conditional power under 20%?**

Yes. The skill's Section 10.6 guidance sets the futility stopping rule at conditional power below 20%. Futility is one of three kinds of stopping rule it defines. The safety rule is triggered by excess serious adverse events (SAEs), specific Grade 4 toxicities, or deaths exceeding a threshold. The SAE and toxicity thresholds are not fixed numbers; they appear as the template placeholders `[threshold-fold increase]` and `>[X]%`. The efficacy rule applies when results cross a pre-specified boundary.